**Possible billing outcomes when the key replaces the token?**

*Writing a runbook. Linked billing app, request accidentally sent with our API key rather than the customer's OAuth access token. List the cases, please.*

What the request carries decides it:

| Request includes | Result |
|---|---|
| `anthropic-user-profile-id` header and `bill_to: "user_profile"` | It fails, or it bills the customer that the header names |
| The header alone | Anthropic bills you, the app's developer |
| Neither | Anthropic bills you |

The `bill_to` value goes in `billing_policy`, and the full guard also sends the `user-profiles-billing-2026-10-01` beta header. So only the combination keeps a misrouted request off your bill. Naming the profile in the header isn't sufficient by itself. Linked billing is part of Claude Platform OAuth, a beta whose behavior can change.